**Preconditions for a sandbox chart reinstall on GKE**

Three things come before reinstalling the self-hosted Claude Managed Agents sandbox chart. The cluster must no longer list `v1alpha1` among its API versions. The `v1beta1` move's requirements must be met, including cluster administrator rights and either Helm 3 or Helm 4.1.1 or later. A staging rehearsal should happen where one is possible. The reinstall is meant for an environment that wasn't switched before GKE removed `v1alpha1`, which you can recognize when `helm upgrade` fails with `no matches for kind "SandboxTemplate"`.